At a veterinary clinic, an intake assistant gathers a pet's history over many turns. Its developer has found a way to stop uploading the earlier turns and now wonders whether the caching setup can be deleted.

It should stay. The Claude API feature in use is a message thread, which lets each call after a conversation's first send only its new messages. That lowers time to first token (TTFT, the wait before output starts) as the client sees it, on every call after the first.

The model still reads the whole conversation, and a thread caches nothing. Prompt caching does a different job: a cache read spares the model from reprocessing the prefix. The clinic should therefore run the thread on top of caching and measure its gain with caching on, never as a replacement for it.